`BetaManagedAgentsDeploymentRun` is the object that the Claude API's beta Run Deployment Now endpoint returns. It is a persistent, append-only record, and it covers a single deployment execution. A call to `POST /v1/deployments/{deployment_id}/run` responds with this object, and in the example response its `type` field has the value `"deployment_run"`.